**Our gateway keeps the stream open with pings while the model is slow to answer, but Claude Desktop eventually gives up. Is there a setting for how long it waits?**

Yes. In Claude Desktop on third-party (3P), the configuration key is `inferenceStreamIdleTimeoutSec`, labeled **Stream idle timeout**. It sets the extra seconds that the app waits for model output on a streaming response that is sending only keep-alive pings, meaning the connection is alive but no model content is arriving. The key applies to the gateway provider only, which is the setup where Claude Desktop sends model requests to an LLM gateway that you host, such as LiteLLM, Portkey, or an in-house proxy. Its default is 300 seconds.